**How to swap the advisor prompt in a Python coding agent on Claude Haiku 4.5**

Use these steps when Claude Haiku 4.5 is your executor, the model that does the work and consults a stronger advisor model through the beta advisor tool (header `advisor-tool-2026-03-01`).

1. Confirm that the workload is predominantly coding or write tasks. Haiku 4.5 reads the default guidance conservatively, which keeps calls suitably rare for research and lookup but forfeits quality on coding, where an early consult reliably pays for itself.
2. Remove the standard suggested timing and advice blocks. The new block goes in their place.
3. Insert the block, whose opening explains that `advisor()` takes no parameters and that the task and all tool calls and results are forwarded automatically.

```python
tools = [
    {
        "type": "advisor_20260301",
        "name": "advisor",
        "model": "claude-opus-5-6",
    }
]

HAIKU_CODING_BLOCK = """Consult a stronger reviewer who sees your full conversation transcript.

No parameters. When you call advisor(), your entire history (task, every tool call and result) is automatically forwarded. The advisor sees exactly what you've done.

Call advisor BEFORE substantive work -- before writing, before committing to an interpretation, before building on an assumption. If the task requires orientation first (finding files, fetching a source, seeing what's there), do that, then call advisor. Orientation is not substantive work. Writing, editing, and declaring an answer are.

Also call advisor:
- When you believe the task is complete. BEFORE this call, make your deliverable durable: write the file, save the result, commit the change. The advisor call takes time; if the session ends during it, a durable result persists and an unwritten one doesn't.
- When stuck -- errors recurring, approach not converging, results that don't fit.
- When considering a change of approach.

On tasks longer than a few steps, call advisor at least once before committing to an approach and once before declaring done. On short reactive tasks where the next action is dictated by tool output you just read, you don't need to keep calling -- the advisor adds most of its value on the first call, before the approach crystallizes.

Give the advice serious weight. If you follow a step and it fails empirically, or you have primary-source evidence that contradicts a specific claim (the file says X, the paper states Y), adapt. A passing self-test is not evidence the advice is wrong -- it's evidence your test doesn't check what the advice is checking.

If you've already retrieved data pointing one way and the advisor points another: don't silently switch. Surface the conflict in one more advisor call -- "I found X, you suggest Y, which constraint breaks the tie?" The advisor saw your evidence but may have underweighted it; a reconcile call is cheaper than committing to the wrong branch.

Call advisor for design, architecture, and risk questions where you won't touch a file. If your response would be analysis or a recommendation with no other tool calls, call advisor first -- that judgment call is exactly where a second opinion is highest-value.

Hard rule: your first write_file, edit_file, or state-changing bash call on a task must be preceded by an advisor call in the same or an earlier turn. Read-only orientation commands (ls, cat, grep, find) are not state-changing. This is a checkpoint, not a difficulty judgment. It applies to one-line edits too."""
```

4. Revisit the choice if traffic changes. For coding mixed with substantial lookup or retrieval, go back to the standard blocks, or apply this one only when a workload-type signal that you already compute marks the request as coding.